**The GitHub and Google Sheets prompt engineering tutorials**

The GitHub tutorial and the Google Sheets tutorial are the two prompt engineering tutorials named in the evaluation set of the Claude Cookbook guide "Retrieval augmented generation" (July 2, 2024). The GitHub tutorial covers prompt engineering concepts with examples. The Google Sheets tutorial is described as a lighter-weight version.